Before letting her engineers join a Model Context Protocol (MCP) group, Adaeze, who runs an open-source program office, wants to know where the project's group rules came from. Her team already knows Kubernetes governance, and she is unsure how much of that experience carries over.

SEP-2149, "MCP Group Governance and Charter Template" (created 2025-01-15, Final), gives the lineage. Its charter template, the structure each Working Group or Interest Group uses to document its mission, scope, leadership and work, was adapted from Kubernetes governance structures. It was then tailored for MCP's specific needs, which were identified through community interviews. Those interviews and feedback surfaced problems such as unclear authority, inconsistent decision-making, participation confusion, scope creep and missing escalation paths.

Adaeze can tell her engineers that Kubernetes was the inspiration, and that they should read the MCP template itself because it is an adaptation made for MCP.